`GET /v1/compliance/apps/chats/generated-files/{claude_gen_file_id}/content` is the Compliance API route for downloading a Claude-generated file, meaning a file the assistant made via tool use in a chat. Requests go to the Claude API host `https://api.anthropic.com`. With the file's id substituted for the `{claude_gen_file_id}` placeholder, the full URL looks like this:

```
https://api.anthropic.com/v1/compliance/apps/chats/generated-files/claude_gen_file_abc123/content
```